**Q: My custom tool in the Python Agent SDK only looks things up and never changes anything. How do I say so, and can I give it a friendlier label as well?**

Both are fields of `ToolAnnotations`, the behavioral hints that the Claude Agent SDK for Python takes in the `annotations` argument of `tool()`. Setting `readOnlyHint` to `True` states that the tool does not modify its environment. Its default is `False`, so you need to set it yourself. The `title` field holds a human-readable title for the tool and defaults to `None`.

```python
from claude_agent_sdk import tool, ToolAnnotations


@tool(
    "search",
    "Search the web",
    {"query": str},
    annotations=ToolAnnotations(title="Web search", readOnlyHint=True),
)
async def search(args):
    return {"content": [{"type": "text", "text": f"Results for: {args['query']}"}]}
```

These are hints only, and clients shouldn't rely on them for security decisions.